**I'm building a tool where Claude answers questions about uploaded PDFs. My users keep asking, "How do I know it read the document right?" Is there anything better than telling them to trust it?**

Yes, Claude's citations feature exists for this problem. Trust is one of the biggest challenges in working with PDFs in Claude, because users often have to take it on faith that the AI is interpreting the document's contents correctly. Citations address that by showing exactly where each piece of information comes from in the source documents. With Claude on Amazon Bedrock, you turn the feature on by adding `"citations": {"enabled": True}` to the document dictionary that carries the PDF. Claude then tracks where it finds information and includes citation data in its response, so your users can go back to the PDF and check.